Before leaving for a month of client meetings, portfolio manager Elena Ruiz wants to see market-moving events for that whole stretch. She wonders how far ahead the tool looks when she says nothing, and whether she can choose a longer window.

In the equity-research plugin of Anthropic's anthropics/financial-services repository, the `catalysts` slash command views or updates the catalyst calendar and accepts an optional timeframe. Its argument hint shows the form:

```
argument-hint: "[timeframe, e.g. 'next 2 weeks']"
```

The command's instruction to Claude covers both cases: "If a timeframe is provided, use it. Otherwise default to the next 2 weeks." Running `catalysts` with no argument would give Elena only the next 2 weeks, which is too short for her trip. She should supply her own timeframe covering the month, and the command tells Claude to use that period.